# How to expand PR Steward from a pilot to more repositories

PR Steward pushes commits to pull requests to address review feedback, and it attempts to fix failing checks and resolve merge conflicts. Setting it up requires the Owner role or the Claude Ship Admin permission in your Claude organization.

**1. Begin on Manual.** Go to **Organization settings > Claude Ship**, click **Edit** beside the repository, and open the **Steward** menu. The menu has four choices: **Off**, **On**, **On (including drafts)**, and **Manual (@claude steward)**. Select Manual.

**2. Ask for fixes and read them.** In a Manual repository, a person with write access starts PR Steward by commenting `@claude steward` or by adding the `claude-pr-steward-watching` label. Either one works on a draft pull request. Neither starts PR Steward on the other pull requests that it skips.

**3. Switch to On.** Once the fixes match what your reviewers would do, return to the same menu and set the repository to **On**.

**4. Leave out specific authors.** To have PR Steward skip someone, add their GitHub username to **Excluded users**, under the **Steward** switch. Keep that list current. When a person in **Excluded users** or in **Runs for** (the setting for whose pull requests PR Steward works on) changes their GitHub username, add the new name to the same list. Until you do, PR Steward can start on an excluded person's pull requests, and it doesn't start on a listed person's.

**5. Repeat for each later repository.** Require reviews there with GitHub branch rules first. Then add the repository, turn on PR Steward for it, and test it. The ceiling is 256 repositories with PR Steward turned on.